A platform engineer at a logistics company is sketching an "edit" form for the agent sessions his dispatchers use, and he needs to know which inputs the form can offer.

Update Session, the beta Managed Agents endpoint of the Claude API at `POST /v1/sessions/{session_id}`, defines five optional body parameters. `agent` changes the agent configuration, limited to `tools` and `mcp_servers`. `budget` is the enforced spend ceiling, `metadata` is a patch of string keys and values, and `title` is the human-readable session name. The fifth, `vault_ids`, is not yet supported, and any request that sets it is rejected, so the form should leave it out.

All of the parameters are optional, so a request can carry only what changed:

```json
{
  "title": "Route 14 delays",
  "metadata": {"depot": "north"}
}
```